An operations administrator at a publishing house, Hana, runs a weekly job that calls `/v1/organizations/tunnels` in the Claude Admin API. She has heard that there is a newer route and wonders whether her job must be rewritten today.

The newer route is the Tunnels API of the Claude API, which supersedes the Admin API endpoints at `/v1/organizations/tunnels`. The older endpoints remain available during a migration window, so her job has not lost its endpoint yet, but it needs to move. For listing tunnels, the Tunnels API offers `GET /v1/tunnels`.

When she migrates, she adds the header `anthropic-beta: mcp-tunnels-2026-06-22`, which the Tunnels API requires. She also notes in her runbook that the Tunnels API is in research preview and may change without a deprecation period.